**Q: People keep saying "agent" when they talk about Claude Managed Agents. Is that a running process, like a bot that's always on?**

No. In Claude Managed Agents (beta), an agent is a configuration, one that you can reuse and that is versioned. It defines a persona and a set of capabilities by bundling five things: the Claude model, the system prompt, the tools, the MCP servers that supply third-party capabilities, and the skills that supply domain-specific context. Together these shape how Claude behaves during a session, which you start separately by pointing at the agent. A "Coding Assistant" agent, for example, might pair `claude-opus-5-6` with a coding-focused system prompt and the pre-built toolset, and each session started from it draws on that setup.